A new client of a log-analysis platform writes in: "Anthropic already approved our team for the Cyber Verification Program. Can you switch that on, and does it cover your other users as well?" The platform's developer is tempted to add one global flag.

A global flag would misplace the approval. When an end customer is approved for an Anthropic program such as the Cyber Verification Program, the approval belongs to that customer, not to the platform they use.

For the client to use the program through the platform, a Claude Platform user profile is required. It is the record that lets Anthropic tell this client's Claude API requests from everyone else's. The developer creates it once with `POST /v1/user_profiles` and sends its `uprof_` ID on the client's requests. Anthropic's guidance on sending an end customer a link to the Verification Portal covers how the approval might apply through the platform.